A library's book-recommendation kiosk runs on Go. Claude searches the catalog through functions that the SDK executes, and visitors watch the text appear. At the end the kiosk has to print Claude's closing reply on a paper slip, and the developer has been capturing screen output to get it.

The Anthropic Go SDK's beta streaming tool runner, which builds each message and runs its tool calls, already offers that reply. After the iteration over `runner.AllStreaming(ctx)` is done, `runner.LastMessage()` returns the last message.

```go
// tools is a []anthropic.BetaTool; params is a BetaMessageNewParams
runner := client.Beta.Messages.NewToolRunnerStreaming(tools, anthropic.BetaToolRunnerParams{BetaMessageNewParams: params, MaxIterations: 5})
for events, err := range runner.AllStreaming(ctx) {
    if err != nil { log.Fatal(err) }
    for event, err := range events {
        if err != nil { log.Fatal(err) }
        fmt.Print(event.Delta.Text)
    }
}
message := runner.LastMessage()
```

She passes `message` to the slip printer code and deletes the screen capture.